Triggering a Claude Managed Agents deployment by hand produces no deployment run webhooks, since these beta events are reserved for scheduled runs. For a scheduled run, the run ID in `data.id` links `deployment_run.started` to its result: `deployment_run.succeeded` if a session was created, `deployment_run.failed` if not. To track what the new session does, subscribe to session events or fetch the deployment run and read `session_id`. To find out why a run failed, fetch the deployment run for the error details.